Dmitri is tidying the room labels at an insurance brokerage: one needs changing and another is no longer wanted. The Zoom Rooms API handles both through the path for an individual tag, as listed in the Zoom plugin's `rooms.md` in the anthropics/knowledge-work-plugins repository.

```
PATCH  https://api.zoom.us/v2/rooms/tags/{tagId}
DELETE https://api.zoom.us/v2/rooms/tags/{tagId}
```

To edit a tag he sends `PATCH`, the operation named `editZoomRoomTag`. To delete a tag he sends `DELETE`, the operation named `deleteZoomRoomTag`. In each case `{tagId}` identifies the tag. Deleting a tag is a different operation from un-assigning tags from one room, which uses `DELETE /rooms/{roomId}/tags` (`unassignZoomRoomTag`). Because scope names are defined per operation, Dmitri checks the Zoom API Hub pages for the exact scopes.